Developer API keys are secrets, and the Claude Console treats them accordingly: the complete key appears one time, right after you create it. Copy it at that moment and put it in a safe place, for example a secrets manager, so your code can use it to call the Claude API. Since the Console never shows the full value again, the remedy for a misplaced key is to create a new one.